**Our web app is TypeScript and our backend is Go. Both list Claude models with a beta flag. What changes in each for API version `2026-10-21`?**

Both lose the beta field on the non-beta Models parameter types, so both calls move to the beta client.

In TypeScript, `Anthropic.ModelRetrieveParams` and `Anthropic.ModelListParams` have no `betas` property:

```typescript
const page = await client.beta.models.list({ betas: [beta] });
```

In Go, `ModelGetParams` and `ModelListParams` have no `Betas` field. The struct changes along with the method, to `anthropic.BetaModelListParams`:

```go
page, err := client.Beta.Models.List(ctx, anthropic.BetaModelListParams{
	Betas: []anthropic.AnthropicBeta{beta},
})
```

In either language, the beta Models methods return `BetaModelInfo` where the non-beta methods return `ModelInfo`.